**HCL for turning off one GitHub MCP tool on my agent?**

With the Terraform provider for Claude Managed Agents (beta), put an `mcp_toolset` in the `tools` argument of the `anthropic_beta_agent` resource. This disables `delete_repository` on the Model Context Protocol (MCP) server named `github` and leaves its other tools enabled:

```hcl
tools = [
  {
    mcp_toolset = {
      mcp_server_name = "github"
      configs = [
        { name = "delete_repository", enabled = false },
      ]
    }
  },
]
```

For the opposite approach, an allowlist, add `default_config = { enabled = false }` inside `mcp_toolset` and fill `configs` with entries such as `{ name = "get_issue", enabled = true }`. Only the listed tools are then on. In both forms, `mcp_server_name` must match the name of a server that the agent declares.